An engineer at a library-catalog vendor wants agent code to have no route to the outside world. The cluster is Azure Kubernetes Service (AKS), and its network policies are enforced by the `azure` engine.

Self-hosted Claude Managed Agents needs to know that engine. Its name, one of `cilium`, `calico`, or `azure`, goes in `aks.networkPolicy`, and it limits which `egress.mode` values (the setting for what sandboxes can reach) are usable. On any engine other than `cilium`, keep `publicInternet`:

```yaml
platform: aks
aks:
  networkPolicy: azure
egress:
  mode: publicInternet
```

The restricted modes, `closed` and `gateway`, have three requirements on AKS: the `cilium` engine, LocalDNS (the DNS proxy on each node) turned off, and extra setup described in the documentation inside the release's archive. This vendor can't use `closed` mode until its cluster meets all three.